**Authentication for Update Federation Issuer**

Update Federation Issuer, the Claude API endpoint that partially updates a registered external OIDC identity provider, requires an OAuth access token carrying the `org:admin` scope. Two routes produce such a token. One is the command below, and the other is a workload identity federation rule.

```bash
ant auth login --scope org:admin
```

Admin API keys are not accepted by `POST /v1/organizations/federation_issuers/{federation_issuer_id}`. The OAuth token travels in the `Authorization: Bearer` header of the request.